**Q: We have an old RBAC group nobody uses anymore. Can I get rid of it from my Go cleanup tool, and what comes back when I do?**

Yes, with the beta method `client.Beta.Organization.RBACGroups.Delete` in the Anthropic Go SDK. It deletes an RBAC (role-based access control) group and needs only a `context.Context` and the group's ID as a string. No params struct is involved.

```go
deleted, err := client.Beta.Organization.RBACGroups.Delete(ctx, rbacGroupID)
```

The request is DELETE /v1/organizations/rbac_groups/{rbac_group_id}, and the method returns `(*anthropic.BetaDeletedRBACGroup, error)`. So `deleted` is a `BetaDeletedRBACGroup` pointer, a different type from the `*anthropic.BetaRBACGroup` that `New`, `Get` and `Update` return on the same service.